**Should each browser action's result go back to Claude in its own message? And what do I even say for a click?**

Collect them into one message. When Claude issues several calls in a turn with the Claude API's browser use tool (`browser_toolset_20260801`), the next `user` message holds one `tool_result` for every `tool_use`. Each result echoes `toolset_name`, and for something like a click a brief text acknowledgment is typical:

```json
{
  "type": "tool_result",
  "tool_use_id": "toolu_01D7FLrfh4GYq7yT1ULFeyMV",
  "toolset_name": "browser",
  "content": "Clicked element ref_3."
}
```

Some actions load a new page. Pressing Enter in a search box brings up a results page, for instance, so that `key` result also carries a `browser_state` block, which reports the tab's updated URL.